Certified queries (beta) in Claude Data, the official queries a data team has approved, respond to edits differently depending on who makes them. If the user has permission to certify, publishing their changes updates the certified query. If the user lacks that permission, they can still save their changes, but their version won't have the certified badge. The feature is on by default on Team plans and off by default on Enterprise plans.